Every quarter, a research associate loses several days to the same chore. He copies results out of a dozen lab notebook entries, pastes them into a spreadsheet, lines up two mouse studies side by side, checks the figures, and writes it all up for his group leader.

Preclinical study analysis in Claude replaces that manual compilation. With Claude connected to a research platform such as Benchling, it retrieves data from multiple notebook entries and sources, synthesizes comparisons across experiments, and creates a polished report. Work that took days of compiling and validating across tools happens in minutes.

To use it, he connects Claude to the platform that holds his data. For Benchling, that means the Benchling connector under Customize → Connectors. He then tells Claude which studies to compare and what he wants to understand about them.